`send_message` is a tool in Toffu, a marketing plugin on the Claude marketplace, that hands a task to the Toffu agent for analysis, reports and drafts. Its scope is restricted: it cannot change ad accounts, publish content, send messages or edit Toffu settings. Any change it proposes comes back as a draft, which the user applies with the `propose_*` tools and `apply_change`.